Performance near Claude Opus 4.8 for less money was how Anthropic positioned one of its Sonnet releases. A chart published with the announcement showed agentic search pass rate against cost, and in some cases the cheaper model equaled Opus 4.8. Anthropic's wording for overall performance was "close to Claude Opus 4.8 at a lower price." The model it described was Claude Sonnet 5.